**Q: If all I have is a street address, does Cotality's MCP server have a tool for finding the property? I assumed it would.**

It does. Cotality's MCP server in the Claude marketplace lists two property lookup tools, both under the `clip-` prefix:

```
clip-find_property_by_address
clip-find_property_by_clip
```

The first, `clip-find_property_by_address`, is the one whose name matches your case of starting from an address. The second is `clip-find_property_by_clip`. These two are the only tools among the server's 21 whose names use `find` instead of `get`. Address-based work is also one of Cotality's stated example uses: looking up ownership and property characteristics for specific addresses from within Claude.